**We rolled a plugin back to an older version and I expected `claude_plugin_updated`. It never came. Wrong event?**

Wrong event, yes. A rollback changes which version members are served, and the Compliance API Activity Feed for Claude Enterprise records that as `claude_plugin_served_version_updated`. Promoting a version is also a served-version change.

`claude_plugin_updated` has a narrower meaning than its name suggests: it is emitted when a new version is uploaded to an existing plugin. The third event in this group is `claude_plugin_deleted`, emitted when a plugin is deleted on its own, either through the Plugins API or in claude.ai. Removals that happen as part of something larger, such as deleting a marketplace, produce no per-plugin event.